Multiagent orchestration in Claude Managed Agents has specialist agents working in parallel on a shared filesystem and contributing to the overall context of the lead agent that delegated to them. The lead agent can check back in with other agents mid-workflow, because events are persistent and every agent remembers what it has done. Each step can be traced in the Claude Console, which shows which agent did what, in what order, and why.